The MCP Scientific Computing Interest Group has an initial agenda of three discussion topics for the Model Context Protocol (MCP), each with the status Open. The first is a quantities extension covering units, dimensions and semantics in tool schemas. The second is reproducibility, meaning provenance and versioning metadata for computed results. The third is standards interoperability, which relates MCP to existing scientific formats and vocabularies. The list is not exhaustive and will evolve as the group identifies new areas of interest.